**What values can I give `open_telemetry:` when building an Anthropic client in Ruby? I figured it had to be a hash, so I'm unsure how to say "no tracing".**

A hash is one of two forms. The `open_telemetry:` option of `Anthropic::Client.new` takes either a hash of settings or the value `false`. Passing `false` gives you a client with OpenTelemetry tracing switched off.

```ruby
client = Anthropic::Client.new(open_telemetry: {tracer_provider: OpenTelemetry.tracer_provider, traces: {content_mode: :content}})
quiet_client = Anthropic::Client.new(open_telemetry: false)
```

The first line shows the hash form, with a tracer provider and a content mode. The second shows the off switch. Both clients can exist in one Ruby program, so you can send the Claude API calls that you want traced through `client` and the others through `quiet_client`.